Rhea is reviewing a junior colleague's pull request that exposes warehouse functions to Claude. One function is called `do_it`, its arguments carry no types or explanations, and nothing checks for bad input. She wants concrete review comments.

The code uses the MCP Python SDK, which converts each function signature marked with `@mcp.tool` into the tool's JSON schema, so the signature needs care. Rhea asks for four changes. First, import `Field` with `from pydantic import Field` and use it to describe each parameter. Second, add type hints to specify parameter types, as in `doc_id: str = Field(description="Id of the document to read")`. Third, include error handling for edge cases, such as raising a `ValueError` when an ID is not found. Fourth, write clear, descriptive tool names and descriptions, along the lines of `read_doc_contents` with "Read the contents of a document and return it as a string."